# Decision guide: will Claude Code server-managed settings reach this session?

Server-managed settings are configured by an Owner in the claude.ai admin console on Claude for Teams or Claude for Enterprise. Use these questions to decide whether they cover a given workload.

**Which organization owns the credential?** That organization's managed settings are the ones the session receives. An API key created in the Claude Console belongs to a Console organization, separate from the claude.ai one. A CI job using such a key therefore misses what was set in claude.ai Admin Settings.

**Is the credential an organization service key?** A service key isn't tied to a member, and sessions using one receive no server-managed settings. Claude Tag sessions in Slack channels are an example.

**Is it a Cowork session on the user's machine?** Claude Code makes no fetch from the admin console there. Two kinds of control still operate:

- claude.ai enforces `strictKnownMarketplaces` and `blockedMarketplaces` on its own when a Cowork user adds a marketplace from a git repository on claude.ai, or from Cowork's **Customize** or **Plugins** page.
- The Claude desktop app reads `browserExternalPageTools` and `disableBrowserExternalNavigation` directly, so setting either key also restricts its built-in browser in Cowork and chat.

**Does the deployment run on Amazon Bedrock, Google Cloud's Agent Platform, Microsoft Foundry or Claude Platform on AWS?** Choose a self-hosted Claude apps gateway for equivalent remote delivery. Clients signed in to the gateway get managed settings from it rather than from `api.anthropic.com`. Plan for its startup behavior: a client unable to reach the gateway exits with an error and doesn't fall back to cached settings. The hourly background refresh is fail-open on both channels.